Which Microsoft Purview sensitivity labels a chat file carried at the moment of upload is something the Claude Compliance API can report, as Found, NotApplicable, Unreadable or NotChecked. Sometimes it has no answer and returns null instead: always for a project file, and also, for example, when the file was uploaded while Anthropic had not enabled this field for the organization. The field in the `FileRetrieveResponse` object is `purview_sensitivity_labels`.